**Q: I switched from Claude Opus 4.8 to Claude Opus 5 and now get a 400. The request uses effort `xhigh` with thinking turned off. What broke?**

That combination is invalid on Claude Opus 5. The model allows disabling thinking only when effort is `high` or below. Sending this setting together with effort `xhigh` or `max` returns a 400 error:

```
thinking: {"type": "disabled"}
```

This is a breaking change from Claude Opus 4.8, which explains why it surfaced during your migration. You can fix it in either direction. Lower effort to `high`, `medium`, or `low` and keep thinking disabled, or stay at `xhigh` and drop the disabled setting, since thinking is on by default on Claude Opus 5.